Items in `limits` take two shapes in the Claude Rate Limits API. On the organization endpoint each is a plain `{type, value}` pair. In the default workspace response, which lists overrides only, each also has `org_limit` and `"source": {"type": "workspace"}`. `org_limit` is the organization's value for that same limiter, and it is `null` if the organization has no configured limit for the limiter type. The example values below show the organization shape first and the workspace shape second.

```json
{ "type": "requests_per_minute", "value": 4000 }
```

```json
{ "type": "requests_per_minute", "value": 1000,
  "org_limit": 4000, "source": { "type": "workspace" } }
```